For teams that want Claude's help with responding to incidents, triaging alerts, checking deploys, judging service health, managing on-call, writing incident communications, and running retrospectives, the Claude marketplace on claude.com lists one plugin covering all seven areas. That plugin is Rootly. Several of its skills work from Rootly data, including alerts, incident evidence, and on-call coverage.